Before estimating the work, a developer on a photo-archive product wants to know which protocol Claude account login speaks. He also wonders whether the archive's connector in Claude and its website each need a separate registration.

Signing in with Claude, which is in beta, runs on Claude Platform OAuth. Each sign-in is an OpenID Connect (OIDC) authorization code flow with Proof Key for Code Exchange (PKCE). Anthropic acts as the OpenID provider.

Registration happens once. The developer registers the product as a single OAuth app and gets its client ID. Both the connector and the product use that one app, so the archive needs no second registration. His estimate should cover an OIDC authorization code flow with PKCE, and allow for endpoints and parameters changing during the beta.